**The tool selection setting changes each step, and caching stopped working**

A workflow on the Claude API alters its tool selection setting at each step, and the prompt cache never hits. That variation between requests is a likely cause. If the workflow can run with one unchanged value, stop varying it. If the value has to change, move the `cache_control` breakpoint so that it sits ahead of where the requests start to differ. The setting in question is `tool_choice`.